`spawn_blocking` takes the place of `tokio::spawn` when the slow step in a Claude Managed Agents (beta) event loop written in Rust is blocking code. The step can be a custom tool or an approval. Take a synchronous tool function of your own:

```rust
let output: String = run_custom_tool(name, input);
```

If `run_custom_tool` is slow and blocks until it has a result, run it with `spawn_blocking`, and the loop keeps reading the session's event stream through `stream.try_next()` in the meantime.